A self-hosted sandbox worker in Claude Managed Agents (beta) that wraps an MCP server as custom tools learns the server's tool list once, when it starts. It performs no discovery afterward and has no way to add a tool to a session that is already running. Bringing it up to date after the server's tools change takes two actions in order:

1. Declare the tools again, either on the agent or on an idle session by updating the agent configuration.
2. Restart the worker.